**Correct source type, still rejected**

Naming a supported source type isn't sufficient for a plugin entry in a Claude Code marketplace to validate. The object also has to carry each field that the type requires, with a value of the right type. A maintainer who points an entry at GitHub with the `github` type but forgets `repo` has written an incomplete source. Checking that `marketplace.json` with `claude plugin validate` yields an error that doesn't name the missing field:

```
plugins.i.source: Invalid input
```